**`fetch_entra_token_via_federation()`: a Python token provider for AKS**

`fetch_entra_token_via_federation()` returns a Microsoft Entra access token for an Azure Kubernetes Service (AKS) pod that calls the Claude API through Entra Workload Identity. It reads the projected Kubernetes token inside the function, posts it to Entra, raises on an HTTP error, and returns `access_token`. `<APP_ID>` is the client ID of the app registration that represents the Claude API audience.

```python
import os
from pathlib import Path

import requests


def fetch_entra_token_via_federation() -> str:
    federated_token = Path(os.environ["AZURE_FEDERATED_TOKEN_FILE"]).read_text()
    response = requests.post(
        f"https://login.microsoftonline.com/{os.environ['AZURE_TENANT_ID']}/oauth2/v2.0/token",
        data={
            "client_id": os.environ["AZURE_CLIENT_ID"],
            "grant_type": "client_credentials",
            "scope": "api://<APP_ID>/.default",
            "client_assertion_type": "urn:ietf:params:oauth:client-assertion-type:jwt-bearer",
            "client_assertion": federated_token,
        },
        timeout=5,
    )
    response.raise_for_status()
    return response.json()["access_token"]
```